Whenever a resident switches on night mode, a smart-home assistant on Claude Sonnet 5.5 inserts an operator note into the chat at once. Usually this works. It fails with a 400 error when the switch is flipped just after Claude has asked to run the thermostat tool.

The note is a mid-conversation system message: a `role: "system"` entry in the Messages API `messages` array. When such a message carries content (`text`, `tool_addition`, or `tool_removal` blocks), three conditions must all hold, or the API returns 400:

1. It comes directly after a `user` turn, including one with `tool_result` blocks, or after an `assistant` turn ending in a server tool result.
2. An `assistant` turn follows it, or it is the last entry in the array.
3. It does not separate a `tool_use` block from its `tool_result`.

The fix is to hold the note until the thermostat's `tool_result` is appended, then add it.